"Optimize code performance quickly," Anthropic's article of October 6, 2025, includes an illustrative Claude.ai exchange. A user pastes a 20-line function with nested loops and writes: "This function is slowing down our user dashboard. How can I make it faster?" In the example, Claude names two main bottlenecks. The nested loop creates O(n²), or quadratic, complexity, and a database call is made inside the inner loop. Claude then offers an optimized version using a single query and a hash map lookup.